The `.gitignore` of anthropics/agent-sdk-workshop, the hands-on workshop repo for the Python Claude Agent SDK, covers the environment file `.env`, the file `memory_store.json` and the `__pycache__/` directory:

```
.env
memory_store.json
__pycache__/
```

The `.env` file is the one that attendees create by copying `.env.example` and into which they paste their API key, so ignoring it keeps that key out of Git commits.